# Troubleshooting: PR Steward didn't start on a pull request

**Applies to:** PR Steward, the agent that pushes fixes to GitHub pull requests, in public beta on Team and Enterprise plans.

**Symptom:** A pull request is open, but it lacks the `claude-pr-steward-watching` label. A pull request has that label while PR Steward watches it, pushing commits and replying to comments without asking first.

**Has a starting event happened?** In a repository where PR Steward is set to **On**, these events start it:

- opening a pull request
- reopening a pull request
- marking a draft as ready for review
- the next push to an open pull request that PR Steward hasn't started on before

An open pull request that the agent has never started on gets picked up at its next push.

**Is the pull request a kind that PR Steward skips?** It passes over drafts, pull requests from forks, and pull requests opened by someone who lacks write access to the repository. For a draft, mark it as ready for review. An Owner or Claude Ship admin can also change the repository's setting so that drafts are included.

**Is the repository set to wait for a request?** An Owner or Claude Ship admin can configure a repository so that PR Steward normally starts only when someone asks it to. Check with them which setting is in effect.

**Did a bot open the pull request?** PR Steward skips a bot's pull requests unless three conditions all hold: the repository is on github.com, it is set to **On**, and it lists that bot. When all three are met, the automatic start still comes only after a check fails. No label on a listed bot's pull request with passing checks is the expected behavior.